**A tour of what a finished hill-climb leaves behind**

Four things are in a defined state at the end of a `/claude-api hillclimb` run, the loop that tunes a Claude-powered app against a fixed eval. Each answers a different question.

| Deliverable | Question it answers | Final state |
|---|---|---|
| The codebase | What code do I have now? | Set to the version that won on test |
| `narrative.md` | What happened and what is recommended? | Rewritten one last time |
| `report.html` | What happened on each case? | Regenerated one last time, after `narrative.md` |
| Short text report | What should a reviewer read? | PR description or markdown file |

Start with `narrative.md`. The final status table sits at the top. Below it comes an executive summary in four parts: **Recommended change**, **Versus baseline**, **Why trust this** and **What else was tried**.

Move to `report.html` for individual cases. It is produced by either the full builder or the lite builder, and the choice determines what you find there: the full viewer offers transcripts, while the lite version offers trace files.

The short text report is written in parallel. A user who wants a pull request gets it in the PR description, and anyone else gets it as a markdown file. It is a companion to `report.html`, never a substitute, so it points to that file for transcripts, trace files and per-case detail and does not repeat them inline. If the last round tried was not the test winner, the codebase is moved to the winning version.